# Code review: building a RAG prompt for Claude in Python

The change below replaces a prompt that held a whole financial report with one built by Retrieval Augmented Generation (RAG), where the report is split into chunks ahead of time and only the relevant chunks are sent to Claude. `find_relevant_chunks` is the application's own search function.

```python
def build_prompt(question, chunks):
    relevant = find_relevant_chunks(question, chunks)
    document_text = "\n\n".join(relevant)
    return f"""Answer the user's question about the financial document.

<user_question>
{question}
</user_question>

<financial_document>
{document_text}
</financial_document>"""
```

**Purpose.** The function addresses the right problem. A user with a massive report may ask, "What risk factors does this company have?", and Claude can answer effectively only when the right information from the report is in the prompt.

**Prompt layout.** Putting the question in `user_question` tags and the retrieved text in `financial_document` tags is a workable structure for a RAG prompt. Note that `document_text` is assembled from `relevant`, so `financial_document` holds the matching chunks and never the full report by default.

**Suggested test.** Call the function with "What risks does this company face?" The search should locate the chunk about "Risk Factors", and the resulting prompt should contain that section without unrelated ones such as "Auditor's Report".

**What the change gains.**

- Claude gets to focus on only the content most relevant to the question.
- Prompts shrink, which makes them cheaper and faster to run.
- Very large documents become workable.
- The approach also works with multiple documents, so `chunks` can come from more than one report.

**Verdict.** Approved once the test is added.